A pet-food brand's deployment script reapplies the same Claude configuration to its Slack channels on every merge. After most runs the change history stays quiet, yet some runs leave entries although no value in the config file was edited. The developer suspects a bug.

Both results match how the Activity Feed treats Claude Tag requests. While the Compliance API is on, a request to the Claude Tag API (beta, Claude Enterprise organizations only) that changes nothing records no event. The exception is a request that sends a secret, which is not covered by that rule even when it changes nothing.

To explain an unexpected entry, the developer checks whether the matching request included a secret. A silent run is not evidence that the script failed, since resending identical settings without a secret leaves no trace in the feed.